**Our Claude Code hook matches `Edit|Write`, so every file change gets checked and we can skip the CI check, correct?**

That leaves a gap. A hook with the matcher `Edit|Write` does not fire when a shell command rewrites a file, so a change made that way never reaches the hook's policy script. Keep the hook for feedback at the moment of the edit, and also run the same script as a required check on every pull request.

Claude Academy's example does this with `scripts/check-endpoints.sh`. The hook runs it after each edit to a file in `claims-api/routes/`, and a pull request workflow runs it across `claims-api/routes/*.py`. The second run catches a violation that reached the branch without passing through the hook.